**Who can create a new environment or its key?**

An engineer on a self-hosted Claude Managed Agents server may be able to run sessions in an environment and read it, yet be unable to edit it, delete it, add another one, or create a key for it. That is the expected access for the `developer` and `user` roles, which also allow listing environments. The management operations require the `admin` role or the server API key.